An edit intended to make a Claude API agent finish sooner can turn out to lengthen the task instead, or it can shorten it as hoped. Changes to the agent's loop behave this way, and the direction is established by timing the current setup beside the modified one on the same tasks. Loop changes are therefore among the examples behind the rule that no latency lever on the Claude API is free.